**Q: Auth and reconnect behavior, per MCP server type?**

The plugin-dev toolkit's comparison of MCP (Model Context Protocol) server types for Claude Code plugins covers both.

For authentication, stdio (standard input/output) servers use environment variables. SSE (server-sent events) servers use OAuth or headers. HTTP and WebSocket servers both use headers, so SSE is the only type for which the comparison lists OAuth.

For reconnection, stdio relies on process respawn. SSE and WebSocket reconnect automatically. The comparison marks reconnection as N/A for HTTP, which it also classes as stateless.